Grace looks after a small build script that asks Claude one question and prints one answer. It currently opens a whole session, loops over the stream, and closes it, which feels like too much for a single exchange. The script runs on TypeScript Agent SDK 0.2.x.

The V2 session API included a one-shot convenience function for single-turn queries, `unstable_v2_prompt()`. It accepts the prompt string and an options object with `model` (additional options are supported), and returns `Promise<SDKResultMessage>`:

```typescript
import { unstable_v2_prompt } from "@anthropic-ai/claude-agent-sdk";

const result = await unstable_v2_prompt("What is 2 + 2?", {
  model: "claude-opus-4-7"
});
if (result.subtype === "success") {
  console.log(result.result);
}
```

No session has to be maintained. The function is unsupported and was removed in Agent SDK 0.3.142. There Grace would call `query()` and read `msg.result` from the message whose `type` is `"result"` and `subtype` is `"success"`.